Two kinds of Claude Office add-in deployment can leave out the Entra SSO admin consent step described by the claude-for-msft-365-install plugin. The first is a gateway or Vertex setup with org-wide config, which doesn't use Entra at all. The second is an organization with its own Entra app, identified through `graph_client_id`, where consent is handled on that app directly. The Azure admin consent for Entra single sign-on applies only when the add-in's manifest contains `entra_sso=1`.